**The modelcontextprotocol/ext-auth repository**

`modelcontextprotocol/ext-auth` is the GitHub repository that holds the official authorization extensions for the Model Context Protocol (MCP). It is located at https://github.com/modelcontextprotocol/ext-auth. Three kinds of material are kept there: the source code, the specifications, and reference implementations of the extensions. These extensions supply authorization mechanisms that go beyond what the core MCP specification defines.